**Size-based chunking**

Size-based chunking divides text into strings of equal length. Among the ways to split documents for a RAG (Retrieval Augmented Generation) pipeline built with the Claude API, it is the simplest. A 325-character document, for example, might be split into three chunks of roughly 108 characters each. The method is easy to implement, and it works with any type of document.